**Error code `sandbox_egress_restricted`**

`sandbox_egress_restricted` is an error code that the Claude API's Create RBAC Group endpoint, `POST /v1/organizations/rbac_groups`, can return. It comes with HTTP status 403, and it appears as the value of `error.details.error_code` in the response body. The endpoint, which is available to Claude Enterprise organizations only, can also return the Claude API's general HTTP errors.